**`company-profile.md` and shared-profile changes**

`company-profile.md` is the shared profile used across Anthropic's claude-for-legal plugins. Under the employment-legal `customize` skill, changes to company name, industry, jurisdictions, practice setting or stage are written there:

```
~/.claude/plugins/config/claude-for-legal/company-profile.md
```

Claude is then to tell the user: "This change affects all 12 plugins — any plugin that reads your jurisdiction footprint now sees [new value]."